**Why a workflow kept going with `null`, or ended with an error**

A `null` where an agent's result should be, in a Claude Code dynamic workflow that kept running, can mean the agent exhausted its restart attempts. A run that ended with the agent's error means the JavaScript script awaited that `agent()` call directly. Either way, asking Claude for a relaunch is how you retry. The run survives the failure and substitutes `null` when the agent was called within `parallel()` or `pipeline()`.